**Design note: preparing a Claude Managed Agents agent for a new model**

In Claude Managed Agents (beta), adopting a newly released Claude model means changing `model` on the agent definition. The next session you create picks up the change, apart from certain cases that keep the old model. There is nothing to adjust for `max_tokens`, `thinking` or the conversation history, since the service manages all three. The preparation lies elsewhere and comes before the update.

*Access.* The workspace has to be able to use the new model, have rate limits high enough for it, and satisfy any data retention requirement that applies. A successful update doesn't prove the last point: without the required retention the update can still go through, and sessions then report `session.error` when they call the model.

*Prompts.* Working from the new model's prompting guide, draft revisions to three things: the agent's system prompt, its skills, and the messages your client sends.

*Effort.* The `effort` setting inside `model` sets the model's effort level. Pick it afresh, with the new model's recommended level as the starting point. When an update omits it and the new model takes an effort level, a default for that model applies, and this default might not match the one the model has on the Messages API.

*Trial.* Make a copy of the agent and give it the new model, the draft prompts, the chosen settings and the chosen advisor, which is a second model that the agent consults. Run your typical tasks on the original and on the copy, then compare results, cost and latency.